# Dividing work between people and agents in Curative's provider contracting

When the health insurer Curative introduced Gwen, an agent built on Claude that negotiates contracts with medical providers, its contracting team did not shrink. Anthropic reported on November 10, 2026 that the team had grown from 45 to about 55 people since Gwen launched, with each person about 2.5 times as productive.

The split follows the type of task. Staff hand Gwen the cold outreach and the paperwork, and they take over warm leads by phone. Curative pays the team on Gwen's deals as well, so that people and agents share one target.

Document work falls to agents. Gwen checks a practice's redlines, meaning its proposed contract edits, against Curative's policy document and writes Python to merge both sides' changes into the final version. A deal can move from web form to signature in as little as an hour. A separate credentialing agent then checks the provider's licenses, and agents load the contract and provider data so claims can price against it.

Pricing exceptions pass through two levels. Gwen first writes out its reasons for exceeding the standard rate template, and a reviewer agent on Claude Sonnet decides whether the rate makes sense. That reviewer clears about two-thirds of requests, and anything non-standard goes to CEO Fred Turner for approval. Turner said a second reviewing agent worked better than simply giving Gwen more authority.

Turner also ties the speed of this process to providers' finances. He believes it helps small practices stay independent, since a new practice that needs three months to get in network and credentialed goes unpaid for those three months.